**Session idle timeout** and **Maximum session length** are Claude for Government settings on the portal's Config page that govern when a user's session ends. The first controls the period of inactivity after which a session ends. The second, if one is set, ends a session that reaches that length. A session also ends when the user or an administrator signs it out. Leaving Claude Desktop open does not by itself keep a session alive. A tenant administrator or organization owner can review both settings.